A podcast summarizing service processes 10 million input tokens and 1 million output tokens a day on Claude Opus 5.5. Before approving a move to Claude Fable 5.2, the founder asks what the bill would look like.

Claude Fable 5.2 costs $8 USD per million input tokens and $40 USD per million output tokens. Claude Opus 5.5 costs $4 USD and $20 USD, so both rates double. At identical token counts with no caching, the day costs $60 on Claude Opus 5.5 and $120 on Claude Fable 5.2.

Prompt cache reads are the part that stays level: $0.20 USD per million tokens on both of these models. That figure isn't universal, since cache read prices differ by model. Token counts may also shift, because a request that omits `effort` runs at `high` on Claude Fable 5.2 and `medium` on Claude Opus 5.5.